**Failure to mitigate and assumption of risk templates (claim-chart skill)**

Failure to mitigate damages and assumption of risk each carry three baseline elements in the claim-chart skill's element templates, in Anthropic's claude-for-legal repository. For failure to mitigate, the plaintiff could have reduced damages by reasonable effort, the plaintiff failed to make that effort, and the amount by which damages could have been reduced is established. For assumption of risk, the plaintiff had actual knowledge of the risk, voluntarily accepted it, and was injured as a result of that risk. Both are affirmative defenses, and both lists give way to controlling law.